# Design note: the life of a replacement setup token on Docker Compose

In Claude Enterprise, an MCP tunnel's setup token lets the setup component do work such as adding its certificate authority (CA) to the tunnel. When that token is missing, or setup failed with it, the repair has four stages: get a token, store it, run setup, and revoke the token once setup passes. Research preview tunnels need release 3.0.0 or later.

**Storage.** The second stage belongs to Helm. On Docker Compose you skip it and paste the token at a prompt, from the deployment directory:

```bash
(
  printf 'Setup token: '; read -rs API_TOKEN; echo
  export API_TOKEN
  docker compose run --rm -T -e API_TOKEN setup </dev/null
)
```

Setup puts its CA and the proxy's server certificate in `data/`, preserves any CA it finds there, and logs `init completed successfully` last. A run that needs no token, as with your own CA, is `docker compose run --rm -T setup`.

**Location.** The first host is the only place to run it. On an added host, setup can give the tunnel a second CA and replace that host's certificate.

**Retirement.** After a pass, complete any interrupted install or procedure. An Owner then revokes, under **Setup tokens**, each token obtained for this install that isn't already revoked. Helm users also delete any `tunnel-setup` Secret. The check of the tunnel's CAs happens immediately, unless setup added a CA or the procedure goes on to serve a new certificate, in which case it follows once that certificate is served.

**Wrong credentials.** An API key or token stored by mistake keeps working. If it's a connect token (a separate tunnel credential) that an install uses, replace it instead of revoking it. Check any other credential for further uses, which revocation cuts off, then have it revoked. Another tunnel's setup token is on that tunnel's page.